**Q: `bedrock-runtime` for Claude: regional endpoints only, full feature set?**

Neither assumption holds. The `bedrock-runtime` route to Claude on Amazon Bedrock has global endpoints as well as regional ones, and it comes with a list of features that it does not support.

Anthropic documents this route as legacy, at `https://platform.claude.com/docs/en/build-with-claude/claude-on-amazon-bedrock-legacy.md`. The SDK client for it is `AnthropicBedrock`. That page shows the client per language and gives the model IDs, both kinds of endpoint and the unsupported features. Compare the unsupported list with what your application calls. Don't confuse this client with `AnthropicBedrockMantle`, which belongs to the separate Claude in Amazon Bedrock integration.